**Code review: a modified Python MCP client**

A developer adapted the Python chatbot client from the Model Context Protocol (MCP) tutorial, which passes an MCP server's tool results to Claude, and submitted these two fragments:

```python
client = MCPClient()
await client.connect_to_server(sys.argv[1:])
await client.chat_loop()
await client.cleanup()
```

```python
tool_results.append({
    "type": "tool_result",
    "tool_use_id": tool_use.id,
    "content": tool_result_content(result),
    "is_error": False,
})
```

**Cleanup can be skipped.** An exception from `chat_loop` bypasses the last line. Hold the connection open while the server is needed, but always close it. Wrap the connect and chat calls in `try` and move `await client.cleanup()` into `finally`, as the tutorial does, so that the connection closes and the server subprocess stops after an error too.

**Tool failures are hidden.** Hard-coding `False` assumes that a failing tool raises an exception. It returns a result instead, so the flag must be read: `"is_error": bool(result.is_error)`.

**The query loop lost two safeguards.** The patch also dropped the `stop_reason` check and the `MAX_TOOL_TURNS` limit. The first, which reads why Claude stopped, prevents a truncated or refused reply from passing as a finished one. The second makes an unsettled query return eventually. If ten rounds of tool calls are too few, increase the constant and keep the cap.

**Tool name filter.** The patch rejects every name outside a private pattern. Validation is allowed, but use the format that MCP specifies; a conforming name should not be refused by a client.

**Security items to confirm before merging.** The API key belongs in `.env`, server responses should be validated, and tool permissions should be handled with caution.